**Q: My job post draft is about 550 words. I think that's in the range job-post-builder aims for, but can you confirm?**

Yes, 550 words is inside it. The Job Post Structure Guide, a reference file in the job-post-builder skill of Anthropic's Small Business plugin, calls 400–700 words the sweet spot for a job post's length. It also names a limit in each direction and what goes wrong past it: a post under 300 words feels thin, and a post over 900 words loses candidates. A draft of about 550 words is clear of both.